# Troubleshooting Claude's tool search tool

The tool search tool lets Claude search definitions marked `defer_loading: true` (deferred tools) and load the matches. These entries cover Messages API problems.

**A 400 error appears after adding prompt caching.**
Look for a tool that has both `defer_loading: true` and `cache_control`. That pairing is rejected. A non-deferred tool should hold the cache breakpoint.

**A search fails with `invalid_tool_input`.**
This error arrives in the body of a 200 response. A malformed regex can cause it, and so can a pattern longer than the 200-character maximum. The corresponding cap for queries to the BM25 search variant is 500 characters.

**Only five tools come back although more should match.**
Five is the default number of results per search. Claude can request a different number by setting `limit` in the search input, using an integer from 1 to 10,000.

**The stream goes quiet in the middle of a response.**
A pause after the search input is expected, because the search is running. Results follow in a `content_block_start` event with a `tool_search_tool_result` block. Its `content` is a `tool_search_tool_search_result`, whose `tool_references` array has entries such as this one:

```json
{"type": "tool_reference", "tool_name": "get_weather"}
```

Claude then carries on with the tools it found.

**Tool search isn't working on Amazon Bedrock (`bedrock-runtime`).**
Check which API the client calls. InvokeModel supports tool search there, and Converse does not. The tool is also available on Amazon Bedrock, the Claude API, Claude Platform on AWS, Claude Models on Google Cloud (Anthropic managed and Google managed) and Microsoft Foundry.